**Support reply: "Can I use `fallbacks` with my setup?"**

Hello,

You asked whether server-side fallback, the beta feature in which the Claude API retries a refused request on another model and returns one response, covers your three workloads. Eligibility depends on the API, the platform and the model.

Your Managed Agents workload is out of scope. Server-side fallback is offered on the Messages API only, so with Managed Agents your app handles the refused turn.

For the two Messages API workloads, check the platform first. The Claude API and Claude Models on Google Cloud (Anthropic managed) both support the feature in beta, and each request must send the `server-side-fallback-2026-07-01` beta. Then look for your model ID here:

| Family | Supported IDs |
|---|---|
| Opus | `claude-opus-5`, `claude-opus-5-5`, `claude-opus-5-6` |
| Sonnet | `claude-sonnet-5-5`, `claude-sonnet-5-6` |
| Fable | `claude-fable-5`, `claude-fable-5-1`, `claude-fable-5-2` |
| Mythos | `claude-mythos-5-1`, `claude-mythos-5-2` |

Your `claude-sonnet-5-6` workload on the Claude API qualifies. Your other workload runs on a platform that isn't one of the two above, so use client-side fallback there, in which the SDK performs the retry. Client-side fallback is also the choice for an unlisted model, or whenever you prefer the SDK to retry. A single request can't combine `fallbacks` with the client-side fallback middleware.

You also mentioned picking the second model from each customer's plan. Where your app's logic makes that choice, retry the refused request on another model from your own code.

Regards,
Developer support